Oluwaseun's invoice-filing script insists that Claude call a tool on every request instead of deciding for itself. He points the script at Claude Sonnet 5.5, and the Claude Messages API answers with a 400 error.

The cause is `tool_choice`. Setting this parameter to `any` or `tool` forces a tool call, and some models reject that. As of October 2026, a forced tool call returns a 400 error on Claude Opus 5.5, Claude Sonnet 5.5, Claude Fable 5.1 and Claude Mythos 5.1. On those four models, `tool_choice` should stay on `auto`, its default, so Oluwaseun removes the forcing value from his request.

This is one of the limits to know when adopting strict tool use, the `strict: true` flag that makes the input of a tool call match the tool's `input_schema`. With his tool marked strict on Claude Sonnet 5.5, `tool_choice` still stays on `auto`.